A loop that runs slow tools in the background for the Claude Messages API can stop while calls are still open, for instance when a request fails or an error interrupts a wait. Three things then need doing: record the finished but unsent results in the conversation history (`messages`), halt the remaining background work, and give each halted call a `failed` result. Anthropic's async tool loop tutorial for Python puts these steps in `end_running_calls()` and makes them run however the main loop, `run_loop()`, exits:

```python
try:
    run_loop()
finally:
    end_running_calls()
```